**An annotated helper: collecting text outputs with a retry (TypeScript)**

The function below gathers the text files that a Claude Managed Agents (beta) agent wrote to `/mnt/session/outputs/` in a cloud sandbox. Call it after the turn completes. It needs `@anthropic-ai/sdk` 0.88.0 or later, because earlier versions have no type for `scope_id`; the equivalent floor for the Python `anthropic` package is 0.92.0.

```ts
async function collectOutputs(client, sessionId: string) {
  for (let attempt = 0; attempt < 3; attempt++) {
    const outputs: Record<string, string> = {};
    for await (const f of client.beta.files.list({
      scope_id: sessionId,
      betas: ["managed-agents-2026-04-01"],
    })) {
      if (!f.downloadable) continue;
      console.log(f.filename, f.size_bytes);
      const resp = await client.beta.files.download(f.id);
      outputs[f.filename] = await resp.text();
    }
    if (Object.keys(outputs).length > 0) return outputs;
    await new Promise((r) => setTimeout(r, 2000));
  }
  return {};
}
```

*The argument.* `sessionId` should be `session.id` as returned by `sessions.create()`, for example `sesn_011CZx...`. The prefix is validated by the API, so the helper forwards the string untouched.

*The filter line.* A session's file list includes the inputs that you mounted as well as the agent's outputs. Testing `f.downloadable` skips the entries that cannot be fetched.

*The metadata.* Each listed entry exposes `filename` and `size_bytes`, which the helper logs before it downloads the file by `f.id` and reads the body with `resp.text()`.

*The outer loop.* Indexing trails the `session.status_idle` event by about 1 to 3 seconds. One first attempt plus two retries matches the advice to try again once or twice. The helper counts downloaded files when it decides whether to retry, since mounted inputs alone do not show that outputs have been indexed.